Which order should the `except` branches take around a Claude API call in Python? The most specific case comes first, so that a broader branch doesn't catch it. With the latest Python SDK, the monthly spend cap (one error code) leads as `anthropic.EnforcedSpendLimitReachedError`. Remaining 429 responses follow as `anthropic.RateLimitError`, failures without a response as `anthropic.APIConnectionError`, and all other error responses as `anthropic.APIStatusError`.

```python
client = anthropic.Anthropic()

try:
    client.messages.create(
        model="claude-opus-5-6",
        max_tokens=1024,
        messages=[{"role": "user", "content": "Write a haiku."}],
    )
except anthropic.EnforcedSpendLimitReachedError:
    print("cap reached")
except anthropic.RateLimitError:
    print("rate limited")
except anthropic.APIConnectionError:
    print("connection failed")
except anthropic.APIStatusError as e:
    print(e.api_message)
```